`agentpolicy stop` and `agentpolicy resume` control whether sessions are served in the `openshell-policy/` demo of anthropics/claude-quickstarts. The dispatcher refuses any session a stop covers. A resume with the same scope lifts the stop, frees the work item left `stopping`, and interrupts the session so its next message runs; checking for stuck work items requires API credentials. If stop prints `THE STOP IS NOT RECORDED`, the ledger could not be written. The sandboxes were still halted, but the dispatcher would serve those sessions again, so fix the disk and run the same stop again.